**Q: I maintain our error handling and I'm jumping the Anthropic PHP SDK from 1.20.0 to 1.24.0. Which new error codes should I know about?**

Three releases in that range added error codes:

- Version 1.21.0 (2026-12-14) added `mcp_server_name_invalid`.
- Version 1.23.0 (2026-12-18) added `organization_mcp_servers_disabled`, `organization_media_urls_disabled` and `schema_compilation_rate_limit_exceeded`.
- Version 1.24.0 (2026-12-21) added `cmek_not_approved`, which was added to message creation.

That makes five codes to add if your handler matches on error codes by name. Put the `cmek_not_approved` case in the code path that creates messages, since that is the operation it was added to.